While tidying her team's shared shell profile, Fatima finds an old line that was added to force a Claude Code feature on. She wonders whether it still does anything. The line sets `CLAUDE_CODE_ALWAYS_ENABLE_EFFORT`.

It can go. Claude Code 2.1.359 (January 5, 2027) removed `CLAUDE_CODE_ALWAYS_ENABLE_EFFORT`, because effort became on by default.

One group on her team does need a replacement. They use Opus 4.5 through Vertex AI, and for Opus 4.5 on Bedrock, Vertex AI or the gateway, the variable to set is `CLAUDE_CODE_MODEL_CAPABILITIES`:

```
export CLAUDE_CODE_MODEL_CAPABILITIES=claude-opus-4-5=effort
```

The value pairs the model name `claude-opus-4-5` with the word `effort`, joined by an equals sign. Fatima deletes the removed variable from the shared profile and gives the new line to the Opus 4.5 group.